**Exact URL for live agent text on a Claude Managed Agents session stream?**

Add the `event_deltas[]` query parameter to the session's event stream endpoint. Event deltas are the beta feature that previews response text while the model is still generating it:

```text
GET /v1/sessions/{session_id}/events/stream?event_deltas%5B%5D=agent.message
```

The `%5B%5D` part is the percent-encoded form of `[]`. The version with literal brackets works too:

```text
GET /v1/sessions/{session_id}/events/stream?event_deltas[]=agent.message
```

One caution applies when you build the request in a shell. There `[]` is a glob pattern, so wrap the URL in quotes whenever it contains literal brackets. With either spelling, the stream sends an `event_start` for each upcoming `agent.message`, followed by `event_delta` events that carry the text fragments.